A moving company's load planner computes van weights in Anthropic's sandbox, then fails with an undefined variable when it tries to write the totals into the dispatcher's local schedule. The planner uses the Claude API's code execution tool, which runs Bash commands and file operations in a sandboxed container, plus a custom REPL on the dispatcher's PC.

These are separate environments. Variables, files and state from the code execution sandbox do not carry over to a client-side execution environment, and nothing carries over in the other direction. A result crosses only when its output is explicitly included in a subsequent tool call, for example by writing the computed totals into the input sent to the local REPL.

Since `claude-opus-5-6` and other supported models can sometimes act as if state were shared, the system prompt should say so:

```text
- Variables, files, and state do NOT persist between different execution environments
- If you need to pass results between environments, explicitly include outputs in subsequent tool calls rather than assuming shared state
```